While building a comic panel detector, a developer hears that Claude works on images whose sides are multiples of 28. He starts adding blank margins himself and dividing coordinates by the rounded-up dimensions, and the panel borders come out slightly off.

Both steps should go. Claude pads every image up to a multiple of 28 pixels on its own, adding space on the bottom and right. Because the coordinate origin is the top left corner, that padding does not move it. He should send the image without margins of his own.

Conversion back to an original uses the resized size before padding, never the padded size. For example, on the Claude API's standard tier (models other than Claude 4.7 and later), a 1920x1080 image is resized to 1456x819. The divisor for y is 819, not the padded 840.